Guests at a ski resort ask the concierge app two kinds of question: news about road closures, found on the web, and lift status, found in the resort's own system. The developer wants to know whether web lookups can always be treated as finished business when a reply comes back.

Usually they can. The `web_search` tool is a server tool on Claude Platform: it runs on Anthropic's infrastructure, and the application sees results directly with no execution code. The lift status function is a client tool, which the resort's code runs.

One exception matters for this app. When Claude calls the server tool in the same group of parallel tool calls (several calls in one response) as one of the developer's client tools, the results-arrive-directly behavior does not hold. A question touching both roads and lifts could produce that mix, so the app cannot assume it never happens.